`thinking-token-count-2026-05-13` is a Claude API beta header that turns on a streamed estimate of reasoning tokens. Sending it adds a field named `estimated_tokens` to `thinking_delta` events, the stream events of a thinking block. An app can use the field to show how much Claude has thought so far. The feature is in beta. Claude Opus 5.6 and Claude Sonnet 5.6 send estimates under any `display` value, while other models skip them under `"summarized"`.